Exporting a PuTTY key in OpenSSH format, then selecting the export as the connection's identity file, is necessary whenever Claude Desktop on Windows won't convert the key for `ssh`. Versions before 18.35363.0 never convert. Later versions don't convert a file that only `~/.ssh/config` names. They also leave alone a key with no passphrase if Windows encrypts its file, or if the file is stored on a network share or on a drive other than the one holding the application-data directory. These limits apply to `.ppk` identity files in SSH remote sessions.